Reading audit records across several linked Claude organizations does not call for enabling a feature in each one separately. A single activation on the parent organization, the holder of linked Claude Console and Claude Enterprise organizations that normally comes with Claude Enterprise, reaches all organizations linked to it. The audit feature that works this way is the Compliance API, and some other features follow the same pattern.